Maintainer group membership in the Model Context Protocol (MCP) project is given to individuals on a merit basis. A person earns it after demonstrating expertise and alignment with MCP's direction. The membership is associated with the person rather than their employer, so no seats are reserved for specific companies. It also has no term limit.